To give a subtitle-translation pipeline an identity of its own, a video editor's developer was about to set up a shared mailbox and invite it to the Anthropic organization as though it were a colleague. Someone would then have had to look after that mailbox and its password.

A service account is the Claude Platform resource meant for this. It is a named, non-human identity inside the Anthropic organization, its ID takes the form `svac_...`, and it lives at the organization level. In contrast to a human user, it has no email, no password and no Claude Console login.

The pipeline acts as the service account through one of two credentials: a service account key, or a federated token obtained through Workload Identity Federation, where a signed token from the team's identity provider is exchanged for short-lived Claude API access.